# Briefing: The Claude Team plan for scientists

**What it is.** The Claude Team plan for scientists is an Anthropic program that offers Claude at a discounted starting rate to scientists working at academic and nonprofit research institutions anywhere in the world.

**Scale and entry route.** Anthropic states that 10,000 scientists worldwide can get Claude at no cost to start. Entry runs through the head of a research group. A principal investigator (PI) who passes verification qualifies for a Claude Team subscription plan, and that PI then adds the members of the research team to seats. Standard seats are free, and Premium seats cost $15 per month.

**What the group works in.** The plan gives access to Claude Science, which Anthropic describes as a workbench for rigorous scientific research. Claude Science runs analyses, searches databases, and traces the steps of a project from data wrangling through to publication.

**Conditions to note.**
- Availability is limited, so the promotional price is not guaranteed to any applicant.
- The final price is confirmed only after verification at sign-up, and terms apply.
- The promotional rates are reserved for verified research groups.
- Those rates last for 12 months, counted from the date of sign-up.
- The listed prices leave out applicable tax, and Anthropic may change them at its discretion.

A PI who is drawing up a budget should therefore treat the $0 and $15 figures as provisional until verification is complete, and as covering one 12-month period once they are confirmed.